Two scripts at a furniture-rental startup read the same list of Claude agents. One needs a few fields from every agent, and the other needs to look at the page that the server returned as a single object. Their author can't tell which of these a filter expression will see.

In the Anthropic CLI (`ant`), `--transform` takes a GJSON path, an expression that picks fields out of JSON. On list endpoints the path is applied to each item, so it is written from the point of view of one agent:

```sh
ant beta:agents list --transform '{id,name,model}' --format jsonl
```

The exception is `--format raw`. With that format, `--transform` runs against the whole page, which suits the second script. At a terminal, leaving `--format` out opens the interactive `explore` view, where `--transform` is ignored on lists.